**I'm writing a parser for the Claude Compliance API's project collaborators call, and I've been assuming every collaborator comes back as a user record. Is that right?**

No, a user is only one of the possibilities. The Claude Compliance API defines the response type for this endpoint, `CollaboratorListResponse`, as one of four variants:

```
CollaboratorListResponse = User or Group or Organization or OrganizationRole
```

The endpoint in question is `GET /v1/compliance/apps/projects/{project_id}/collaborators`, which lists the users, groups, and organization-wide grants on a project. A parser written for `User` alone would cover one variant out of four, so it should also handle `Group`, `Organization` and `OrganizationRole`.